Before adding anything new to Claude, Dele wants to know how much of his work it would reach. He runs a small endurance coaching practice on Fysigo, and his week involves more than writing training plans: he follows how his athletes sleep, what they log after sessions, and what they cook.

The Fysigo plugin in the Claude marketplace, which is for users 18 and over only, names its scope in its listing. It covers training programs, clients and assignments, sleep and recovery, workout logs, recipes and products. It also covers peptide and supplement logs and schedules, which the listing calls "member-entered," meaning that members put that information in themselves. Every task on Dele's list appears there. Claude reaches these areas through the Fysigo MCP connector, the plugin's link to Fysigo.